**When an enterprise brings its own OAuth client to Claude**

An administrator who adds a remote MCP server to Claude by URL, as a custom connector, has the option of entering an OAuth client that belongs to the organization. A second route exists on the listing side: when a listing is set up to collect credentials at connection time, each customer provides the OAuth client for its own connection. Both arrangements are known as a customer-supplied OAuth client, in contrast to the default of sharing the developer's OAuth application.